**One-liner wanted: pull the identity token on a GCE instance and print its claims. Debugging Claude API federation.**

Run this from inside the workload, where the Google Cloud metadata server is reachable:

```bash
curl -sS -H "Metadata-Flavor: Google" \
  "http://metadata.google.internal/computeMetadata/v1/instance/service-accounts/default/identity?audience=https://api.anthropic.com&format=full" \
 | jq -rR 'split(".")[1] | gsub("-";"+") | gsub("_";"/") | @base64d | fromjson'
```

The `curl` call requests a Google-signed identity token for the attached service account, with `https://api.anthropic.com` as the audience. The `format=full` parameter makes the token carry the `email` claim. The `jq` filter takes the token's second dot-separated part, base64-decodes it and parses the JSON payload. Compare the printed claims with your Workload Identity Federation rule before running the exchange.